Inside a `search_result` block, the `content` field is an array, and the Claude Messages API accepts more than one `text` block in it. A `search_result` is the content block that passes your own retrieved material to Claude so it can be cited. All of the text blocks share the result's single `source` and single `title`. An API guide, for instance, can travel as one search result with three passages: one on authentication, one on rate limits and one on error handling. Citations are disabled by default, so add `"citations": {"enabled": true}` to have those passages cited.